**Q: If I set a `budget` on a Claude Managed Agents scheduled deployment, am I right that it limits each run on its own and not the total over the month?**

Yes. A deployment's `budget` has the same shape as a session budget and caps every run separately, not the deployment's cumulative spend. The amount is in cents, so "500" is $5, and that cap applies afresh to each session the schedule starts. Unlike a session's budget, a deployment's budget can be cleared with `null` and set again later.

The `budget` is one of several optional attachments. A scheduled deployment in Claude Managed Agents can also attach files, GitHub, memory stores and vaults, using the same configuration surface as a session.